Resend and read the reply, or list and compare: these are the two ways to learn whether a failed upload landed in Claude Platform's Plugins API, and each belongs to one endpoint. Listing versions and comparing them with a `latest_version_id` saved before the upload is the method for Create a version, which adds a version to an existing plugin. Sending the same request again and interpreting the response is the method for Create a plugin, where a name conflict can reveal an earlier success.